**`max_size`: two-step numeric validation**

`max_size` is the example numeric field in the plugin-settings parsing guide of the plugin-dev toolkit for Claude Code. The guide first confirms that the value is a number with the regex test `[[ "$MAX_SIZE" =~ ^[0-9]+$ ]]`. It then checks the range with `-lt` and `-gt`, using 1 to 10000000 in the example. Failing either step prints an error and exits.

```bash
if ! [[ "$MAX_SIZE" =~ ^[0-9]+$ ]]; then
  echo "max_size must be a number" >&2
  exit 1
fi

if [[ $MAX_SIZE -lt 1 ]] || [[ $MAX_SIZE -gt 10000000 ]]; then
  echo "max_size out of range (1-10000000)" >&2
  exit 1
fi
```